**Q: Tools plus thinking on Claude. Can I strip the thinking out before the next call to keep requests small?**

Leave it in. Claude's thinking works inside a tool-use loop, and your application's part is to send the thinking blocks back as the loop continues. Append each assistant turn to `messages` exactly as it came, including `redacted_thinking` blocks and empty blocks that carry a signature.

If a block is edited, reordered or dropped from a run of blocks, the Claude API returns a 400 error:

```text
messages.{i}.content.{j}: `thinking` or `redacted_thinking` blocks in the latest assistant message cannot be modified. These blocks must remain as they were in the original response.
```

The message says `latest`, but the faulty block can be in any assistant turn. Thinking blocks also belong only in `assistant` messages, never in a `user` message.